**Q: Are there core principles for MCP App UI in Claude, or is it all taste?**

Anthropic's design guidelines for MCP Apps, the interactive interfaces shown inside a Claude conversation, name four principles:

* **Conversational**: the app fits naturally into dialogue and doesn't make users learn new interaction patterns.
* **Contextual**: the arguments that Claude passes to your tool inform what you display and when you display it.
* **Integrated**: styling and conventions are inherited from the containing environment.
* **Adaptive**: variable sizing, mobile viewports, and diverse accessibility needs are all handled gracefully.

All four follow from one idea, which is that the app extends the conversation instead of sitting beside it as a separate product.